A technical lead at a logistics company started with one Claude integration and now looks after five: a shipment-tracking assistant, an internal search tool, two prototypes and a test setup. Keeping track of them all has become a chore, and she wonders whether Anthropic offers a way to run several deployments side by side.

Anthropic introduced Workspaces in the Anthropic API Console on September 10, 2024, with the stated aim of helping developers efficiently manage multiple Claude deployments. A Workspace is a separate environment inside the Console. She can give each deployment, or each family of deployments, its own Workspace, then organize resources, control access and set spend and rate limits for each one.